**Why one Claude model shows reasoning text and another doesn't**

Two Claude models can receive similar requests and return different amounts of visible reasoning, since the models don't share one default for showing it. A thinking block that arrives signed but without text matches the `"omitted"` default of many models. To ask for readable text, set `display` to `"summarized"` in the `thinking` field of the Claude API request, although Claude Opus 5.6 and Claude Sonnet 5.6 can still return an empty block. Thinking comes with request limits too: under adaptive thinking, remove `budget_tokens` and set effort in its place.